Someone who keeps tasks in Todoist and wants Claude to search, complete and manage them can find a plugin for that purpose in the Claude marketplace. It is listed under the name Todoist, and its tagline reads "Search, complete, and manage your tasks in Todoist". The address of the page is claude.com/marketplace/plugins/todoist, and a user can add the plugin to Claude directly from there.